The `allowedProviders` key in Claude Code's managed settings can allow only the LLM gateway at `ANTHROPIC_BASE_URL` (v2.1.285 or later), yet some traffic can still go directly to Anthropic. Examples include:

- Cloud sessions, if a developer has a claude.ai login
- Voice dictation audio, if a developer has a claude.ai login and no gateway credential
- Version checks and telemetry, unless nonessential traffic is turned off

The key governs where a local session's model requests go.